**Q: I'm reconciling last month's Claude invoice against the Spend by project export and the totals disagree. One of our busiest projects shows almost nothing. Is the report broken?**

Probably not. Amounts in the Spend by project report, which belongs to the project tags beta on Claude Enterprise plans, may not match your invoice. They're shown after your organization's discount and before credits, and recent numbers can change until about a week after month end, so an export pulled in the first days of the month may still shift.

Seats may explain the busy project. Usage covered by seats isn't counted in this report, so a project used mostly on seats may show little or no spend.